Declaring an MCP tunnel in Terraform, so that Anthropic can reach MCP servers in a private network, takes only a few lines, because nothing in the block is mandatory:

```terraform
resource "anthropic_beta_tunnel" "example_beta_tunnel" {
  display_name = "Internal MCP servers"
}
```

The resource label and the display name shown are sample values. Besides `display_name`, the only other arguments are `betas` and `deletion_protection`, and each may be omitted. This is the `anthropic_beta_tunnel` resource of the Anthropic Terraform provider.